A brand counsel at a beverage company has two requests on her desk. Marketing wants to know whether a proposed product name is likely to collide with existing marks, and engineering asks whether a new bottle cap design can go ahead. She needs a quick first look at both before spending more time on either.

The ip-legal plugin in Anthropic's Claude for Legal repository (anthropics/claude-for-legal) has a command for each. For the name, she runs `/ip-legal:clearance`, a first-pass trademark clearance that covers a knockout search and similar marks. For the cap, she runs `/ip-legal:fto-triage`, which performs freedom-to-operate (FTO) triage.

The second command has a stated limit: it is triage, not an FTO opinion. Like every output from the Claude for Legal plugins, both results are drafts for attorney review, and she remains responsible for the legal positions taken.